**Porting a Claude Managed Agents setup from Python to C#, with Java and PHP to follow. What's the equivalent of my `web_fetch` override dict?**

These three SDKs build each agent toolset `configs` entry from a per-tool type instead of a dict. For `web_fetch` the type is `BetaManagedAgentsWebFetchToolConfigParams`, and each language constructs it in its own style.

C# uses an object initializer, here disabling the tool:

```csharp
new BetaManagedAgentsWebFetchToolConfigParams { Enabled = false }
```

Java uses a builder passed to `addConfig`, with your settings where the dots are:

```java
.addConfig(BetaManagedAgentsWebFetchToolConfigParams.builder()...build())
```

PHP uses the static `with` method and a named argument:

```php
BetaManagedAgentsWebFetchToolConfigParams::with(enabled: false)
```

The other built-in tools of `agent_toolset_20260401` have their own types, such as `BetaManagedAgentsWebSearchToolConfigParams` for `web_search`.